**Troubleshooting: size estimates that fail on Claude Mythos 5.2**

*Symptom: a 700,000-word collection was expected to fit in the 1M-token context window of Claude Mythos 5.2, but it comes out too large.*

The estimate probably relied on an older rule of thumb. Models released before the current tokenizer fit about 750k words in 1M tokens. The current tokenizer arrived with Claude Opus 4.7, and on it 1M tokens holds roughly 555k words, or about 2.5M Unicode characters. At that ratio, 700,000 words is about 1.26M tokens. Trim or split the input, and redo the estimate with the 555k figure.

*Symptom: a plan assumes 300k output tokens from a Claude Mythos 5.2 batch job.*

The max output of Claude Mythos 5.2 is 128K tokens, which is the limit for the synchronous Messages API. A higher ceiling of 300k output tokens exists on the Message Batches API through the `output-300k-2026-03-24` beta header, but it is listed only for these models: Claude Opus 5.5, Claude Opus 5, Claude Sonnet 5.5, Claude Sonnet 5, Claude Haiku 5.5, Claude Opus 4.8, Claude Opus 4.7, Claude Opus 4.6 and Claude Sonnet 4.6. Claude Mythos 5.2 is absent from that list, so the plan should either divide the output into smaller pieces or use a listed model.

*Symptom: a pipeline expects Claude Mythos 5.2 to return an image.*

Images are supported as input alongside text. The output of Claude Mythos 5.2 is text.

*Symptom: Claude Mythos 5.2 lacks information about late 2026.*

Both its training data cutoff and its reliable knowledge cutoff (the date through which its knowledge is most extensive and reliable) are June 2026.